**How does the default "Anthropic managed" setup compare with Enterprise Frontier Safeguards? Do we lose the top models by staying on the default?**

You keep them. Anthropic managed, the default, offers Claude's most capable models, as Enterprise Frontier Safeguards (EFS, in beta) does. Both are checked by automated safety monitoring that Anthropic runs.

Storage and review are where they part. Anthropic managed keeps Sealed Safety Data (encrypted prompts, responses, and model reasoning) in Anthropic-managed storage, while EFS puts it in your bucket. Safety Cases, meaning cases flagged by monitoring, go to a small, specialized team at Anthropic or to your team on Anthropic managed. On EFS, your team reviews them. On Anthropic managed, Enterprise Data Controls covers review and the encryption key.